A training company needs one very long technical guide for its engineering course, and its Python script has to allow more than 128,000 output tokens. Extended output, a Message Batches API beta, permits up to 300,000 on a model such as Claude Opus 5.5.

In the Python SDK, the call goes through `client.beta.messages.batches.create`, with the beta name passed in `betas`. Both helper types are imported from paths under `anthropic.types.beta`:

```python
import anthropic
from anthropic.types.beta.message_create_params import MessageCreateParamsNonStreaming
from anthropic.types.beta.messages.batch_create_params import Request

client = anthropic.Anthropic()

message_batch = client.beta.messages.batches.create(
    betas=["output-300k-2026-03-24"],
    requests=[
        Request(
            custom_id="long-form-request",
            params=MessageCreateParamsNonStreaming(
                model="claude-opus-5-5",
                max_tokens=300_000,
                messages=[
                    {
                        "role": "user",
                        "content": "Write a comprehensive technical guide to building distributed systems.",
                    }
                ],
            ),
        ),
    ],
)

print(message_batch)
```

Processing is asynchronous, so the script polls the batch's status and retrieves the guide once processing has ended.